An organization owner flipped a switch in the admin portal, saved it, and told her office that Claude could now build presentations. A colleague writes back that nothing looks different in the app he has had open all day. Her director also asks whether the poster-making part could go to the communications team alone at first.

Both questions concern Design and Slides, beta features of Claude Desktop in Claude for Government. After an administrator turns on the **Design** or **Slides** setting under **Product availability > Artifact types** in **Settings > Config**, members get the change when they restart Claude Desktop. The colleague should restart, and his app must be version 6.6395.0 or later.

The director's request is possible too. A switch can be turned on for some members only by turning the feature on for one group, so **Design** can be enabled for the communications team's group.